After an afternoon of hunting for a Claude model that turns text into vectors, the developer of a museum's collection guide gives up and considers prompting Claude to write out lists of numbers for each exhibit description. The goal is to let visitors find artifacts by meaning.

What she needs is an embedding model, which produces numerical representations of text for measuring semantic similarity. Her search came up empty because Anthropic does not offer an embedding model of its own, so the vectors have to come from another vendor.

One such provider is Voyage AI by MongoDB, which has a wide variety of models and capabilities and is the provider that Anthropic's embeddings guide walks through. That coverage does not settle the choice. She should assess a variety of embeddings vendors and pick whichever best fits the museum's specific use case.